A Content Credential (C2PA) on supported media from the Claude API's code execution tool takes the form of a cryptographically signed manifest inside the file's metadata. The manifest names Anthropic as its issuer and includes a timestamp. It also stores this action description: "Claude provided this file at the request of a user and may have created or modified the file contents." No information about the developer, the developer's organization, or the request that produced the file is written into it.